If your plan's usage climbs faster than expected after a large multi-agent job in Claude Code, the number of agents involved is a likely reason. A single scripted run that fans work out to many subagents may spend considerably more tokens than you would have used doing the work in an ordinary chat with Claude. These runs are Claude Code's dynamic workflows, and they draw on the same plan usage and rate limits as your other activity.